In the usage report for a used-car marketplace's Claude API account, one column jumps out at the developer: `uncached_input_tokens` is enormous. She is ready to tell her team that all of it could be billed at a lower rate.

That figure alone is not the savings ceiling (the most that could be saved) for prompt caching. Caching reprices input that is shared and byte-stable across requests, and payload unique to a request can never be cached. The column holds both kinds. Her requests combine a fixed listing-style guide with each seller's own vehicle description and service history. She has to blend the measured number with a profile of the code that builds the requests, which shows how much is stable prefix and how much is unique payload. Only the style guide's share is then repriced at the cache-read rate, which differs by model and is on the Pricing page.